**Q: What would I actually be tracking if I add NYDFS, the Virginia AG and the Colorado AG to the reg-feed-watcher?**

Each covers something different, as described in the Regulatory Source Catalog that accompanies the reg-feed-watcher skill in Anthropic's claude-for-legal regulatory-legal plugin. The press release page of the New York Department of Financial Services (NYDFS) covers enforcement, regulations and cybersecurity (Part 500). The Virginia Attorney General's page covers press releases and VCDPA oversight. The Colorado Attorney General's page covers press releases and rulemaking under the Colorado Privacy Act (CPA), and the catalog adds that this rulemaking is also published via the SOS. All three are HTML pages that need no authentication, and no public RSS was located for any of them when the catalog's URLs were verified in May 2026.